**Troubleshooting: my AI value document reads like it could belong to anyone**

*Situation.* In Claude Academy's course AI Fluency for K-12 Educators, you asked AI to draft your personal AI value document, the short statement of your intentions, principles, and boundaries for using AI. The draft is tidy, but it reads like general advice and you don't recognize yourself in it.

*Why this is a problem.* The course says that a personal set of AI values only works if it reflects how you actually work. Generic best practices do not meet that test, and the document is meant to be grounded in your own context. The course also asks educators to be clear about what they will and won't do with AI, because stated values help them hold their non-negotiables.

*Fix.* The exercise expects you to revise what AI produced. Read the draft carefully and make three kinds of edits:

- Where a line doesn't sound like you, correct it.
- Where something you care about is absent, add it.
- Where a statement is not true of you, remove it.

*An optional comparison.* The course's stretch goal is to share your AI values with a colleague. The purpose is to compare the two sets, not to get approval. Look at where your values and your colleague's differ, and ask what those differences tell you about how context and role shape values.